**`file_id` path parameter of Delete File (Claude API)**

`file_id` is the only path parameter of the Claude API's Delete File endpoint, `DELETE /v1/files/{file_id}`. Its type is string, and its value is the ID of the file to delete. A path parameter is a value placed inside the URL itself, so the ID replaces `{file_id}` as the final segment. In curl, a shell variable can supply it:

```bash
curl https://api.anthropic.com/v1/files/$FILE_ID \
    -X DELETE \
    -H 'anthropic-version: 2026-10-21' \
    -H "Authorization: Bearer $ANTHROPIC_API_KEY"
```